**Design note: trusting a partner organization or moving its calls**

*Situation.* Our Claude Managed Agents (beta) sessions run in `limited` cloud sandboxes, and some sandbox code uses a partner organization's key to pass work to the partner's agent. We weighed three routes.

*Multiagent orchestration.* This replaces calls that pass work between agents, provided the agents can run in the organization that runs the session and can safely share one sandbox, including its files and vault credentials. The partner's agent can't run in our organization, so this route is closed.

*Trusting the partner.* First comes eligibility. The trusted organizations list is not offered to a session organization that has HIPAA readiness on, uses Claude Platform on AWS or Claude Models on Google Cloud (Anthropic managed), or belongs to a K-12 school or district. Such organizations move the calls instead. None of these describes us.

Setup is small. One of our admins enters the partner's organization ID on the Claude Console Security page under **Trusted organizations for sandboxes**, which holds at most 20 entries. Nothing is required of the partner, and only newly started sessions get the change.

The costs are larger. Malicious code in a sandbox could send our data to any trusted organization, so the test is whether we trust the partner with everything in our sandboxes. Calls made with the partner's credentials would follow the partner's data retention, encryption and region settings. Our agent's tool settings, approvals and budget would not apply to them.

*Moving the calls to our servers.* This takes engineering time but adds no organization to the trusted list.

*Decision.* We move the calls, because we trust the partner with the handed-off work but not with every file in the sandbox.